A junior developer at a travel startup is writing the code that parses the reply when her service asks the Claude API for the organization's Workspaces. She assumed a bare array would come back, and her loop fails on the first line.

List Workspaces (`GET /v1/organizations/workspaces`, in the beta organization API) returns an object with four fields:

- `data`: an array of `BetaWorkspace` objects, the Workspaces on this page.
- `first_id`: the first ID in `data`, a string or null.
- `last_id`: the last ID in `data`, a string or null.
- `has_more`: a boolean indicating whether more results exist in the requested page direction.

Her loop should iterate over `data`. The direction matters for `has_more`: when she pages forward with `after_id` it describes later results, and when she pages backward with `before_id` it describes earlier ones.